**Atlar connector: query tools for holdings, entities and roles**

The Atlar connector links Claude to live data in Atlar, a treasury platform whose Claude marketplace listing says that it unifies investments with cash management, payments, forecasting and bank reconciliation. The connector's tool list includes these eight:

```
query_holdings
query_holding_activities
query_portfolios
query_scenarios
query_entities
query_external_accounts
query_third_parties
query_roles
```

Each of them starts with the `query_` prefix, followed by a plural noun such as holdings, portfolios or roles.